**Why does `--transform name` work on `ant beta:agents list`? I expected to have to dig through the response wrapper first.**

On list endpoints, the Anthropic CLI (`ant`) evaluates the `--transform` GJSON path once for every item, so the path is written relative to a single agent and not to the page that wraps the agents:

```sh
ant beta:agents list --transform name --format jsonl
```

One format changes this. With `--format raw`, `ant` applies the path to the whole page, so the expression must be written against the page. A path that suits one mode may not suit the other. At a terminal, always give a list command a `--format`, since the `explore` TUI that opens otherwise ignores `--transform` on lists.